**Q: My cofounder isn't deep in AI infrastructure. How would you explain the architecture of Claude Managed Agents in one breath?**

Borrow the framing from Anthropic's engineering post "Scaling Managed Agents: decoupling the brain from the hands" (https://www.anthropic.com/engineering/managed-agents). As the launch-your-agent example bank summarizes it, there are three parts. The brain is the model plus the harness. The hands are the sandbox. The session is the persistent event log. The bank, collected on 2026-06-14, recommends the post as useful framing language for explaining Claude Managed Agents to a founder briefly.